A franchise operator for car washes finds two fields in each Anthropic record that both seem to name the organization. The developer picked the one starting with `org_` for the tenant column and deleted the other as a duplicate.

Both belong in the stored event, and the tenant slot takes the other one. When Security posture activities from the Compliance API are mapped to OCSF 1.6.0 (the Open Cybersecurity Schema Framework, an open schema for security events), `organization_uuid` goes to `metadata.tenant_uid`. The `organization_id` goes to `unmapped.organization_id`, inside the object that holds fields with no OCSF attribute. Neither value is altered.

```json
{
  "metadata": { "tenant_uid": "91012d09-e48b-438e-a489-1bebfd8fa6f9" },
  "unmapped": { "organization_id": "org_01JuY4bkwkH1x4PodBJaWmh2" }
}
```

If either field is absent or `null` on an activity, leave its attribute out.